Claude Models on Google Cloud (Anthropic managed) is the Claude API, run by Anthropic and reached through a Google Cloud project. It comes with three predefined IAM roles: `roles/claude.viewer`, whose display name is Claude Viewer; `roles/claude.user`, displayed as Claude User; and `roles/claude.admin`, displayed as Claude Admin. Each of these roles is granted on the Google Cloud project.